The Managed Agents portion of the `claude-api` Agent Skill gives Claude language-specific docs plus client patterns for Claude Managed Agents (beta). For Python, TypeScript, C#, Go, Java, PHP, Ruby, and cURL, the docs explain creating persistent agents, starting sessions, streaming events, and handling tool confirmations. The client patterns address lossless stream reconnect, the `processed_at` queued/processed gate, interrupt handling, file-mount pitfalls, and credential handling.